`status.type`, `type` and `setup_template_version` show the starting state of a Google Cloud External Storage, the record the Admin API creates for a bucket in Enterprise Frontier Safeguards (beta) customer-owned storage. A new registration returns them as in this excerpt of the response:

```json
{
  "type": "external_storage",
  "status": {
    "type": "pending_configuration"
  },
  "setup_template_version": null
}
```

If a `provider_config` field such as `bucket_name` or `region` needs a different value and no workspace uses the bucket yet, delete the External Storage and register the bucket once more.